**Q: How are the tools in the Trellis plugin for Claude organized? The names look like they follow a pattern.**

They do. Most tools in the Trellis plugin, listed in the Claude marketplace as "Trellis - Claude for Trial Court Litigators", belong to one of two groups that are marked by a prefix. Names in the Search group begin with `Search-`, and names in the Analytics group begin with `Analytics-`. Each group has its own instructions tool: `Search-get_server_instructions` and `Analytics-get_server_instructions`. Three general tools carry no prefix, namely `get_server_instructions`, `list_skills` and `get_skill`. The name `get_server_instructions` therefore shows up three times in the tool list, once alone and once under each prefix.